A couple who sell homemade jams notice that their chat assistant does well until a customer says "I'll take two jars." At that point someone has to step in, ask for an address and write the order down. They want the assistant to finish the sale itself.

In MyChatBot, this is order taking. Once it is turned on, the MyChatBot sales agent collects what it needs from the customer, namely name, phone and delivery address, and records the order inside the conversation instead of handing the customer to a human. The MyChatBot connector for Claude has a tool for each direction: `enable_order_taking` switches it on and `disable_order_taking` switches it off. The couple can ask Claude to turn it on, and to turn it off again later.